**Alerts for a project that has ended**

Luis retired his team's release-watching agent at noon, yet notifications kept landing on the callback address afterwards. He wants them to stop now.

The call for this is `events/unsubscribe`, part of the Model Context Protocol (MCP) Events extension in SEP-3415 (created 2026-10-05, status Final). It is an eager cleanup: it frees server resources and stops webhook deliveries immediately, without waiting for the subscription's time to live (TTL) to run out. It is not required for correctness, because a subscription expires once the client stops refreshing it.

No-expiry subscriptions are the exception. They never lapse, so `events/unsubscribe` is the only client-initiated cleanup for them, and Luis must send it if his subscription is of that kind. On the other side, a server that grants no expiry MUST NOT count on receiving the call.